**I capped request bodies at 10 MB on my Inference hooks endpoint. Is that enough headroom?**

Usually, but the protocol goes higher. Inference hooks, a Claude Enterprise feature, post the conversation transcript to your AI security server (the HTTPS service that returns allow or deny verdicts), and the transcript is never truncated. About 10 MB is only the practical ceiling that the model's context window imposes. The protocol itself permits bodies up to 64 MiB, so size your limit for that number.

The cost of a low cap is easy to overlook. Refusing a body counts as a webhook failure, and it is not a deny verdict. If your organization's failure handling is set to **Allow the request**, the oversized prompt goes on to the model without being inspected.